Students upload scanned chemistry worksheets to a homework checker. On the Claude API, the developer had each scan uploaded once and referred to it again later, and sometimes passed a web link to a diagram. The checker is now being ported to Claude in Amazon Bedrock, which serves the Messages API at `/anthropic/v1/messages` on the `bedrock-mantle` endpoint.

Both habits depend on input sources that `bedrock-mantle` lacks. The Files API is not available on this endpoint, so the upload-once approach does not carry over. URL sources are not available either, whether the link points to an image or to a document.

Before switching, the developer should search the code for every Files API call and every URL-sourced image or document, and rework those requests so they use neither.